`@anthropic-ai/aws-sdk` is the Anthropic TypeScript SDK package for Claude Platform on AWS, available in beta.

```bash
npm install @anthropic-ai/aws-sdk
```

The package provides the `AnthropicAws` client, which takes a workspace ID in either of two ways: as `workspaceId` passed to the constructor, or through the `ANTHROPIC_AWS_WORKSPACE_ID` environment variable. Amazon Bedrock is a separate platform, covered by `@anthropic-ai/bedrock-sdk` and its own clients.